**Is `managed-agents-2026-04-01` April 1 or January 4?**

*Where I live we put the day before the month, and this Claude API beta name has me second-guessing.*

April 1, 2026. Claude API beta names, the values sent in the `anthropic-beta` header to enable experimental features, typically take the form `feature-name-YYYY-MM-DD`. The feature's name comes first with hyphens between its words, and the beta's release date follows as year, then month, then day. In your example, `managed-agents` is the Claude Managed Agents part and `2026-04-01` is the date. That form is the usual convention, with no guarantee that every beta follows it. Use it to read a name, and take the value you send from the feature's documentation exactly as written, because an invalid name gets a `400` error.